**Q: I run multi-agent workflows in Claude Code. Can hooks react when a teammate goes idle or a task finishes, and can I limit which sub-agents an agent launches?**

Claude Code 2.1.33 added support for both. It introduced two hook events for multi-agent workflows, `TeammateIdle` and `TaskCompleted`. It also added a way to restrict which sub-agents can be spawned: you write the `Task(agent_type)` syntax in the "tools" field of an agent's frontmatter, the block of settings at the top of the agent definition.

```yaml
tools: Task(agent_type)
```

Replace `agent_type` with the type of sub-agent that you want to permit.